Roof inspectors upload thousands of drone photos each week, and their software asks Claude to describe the visible damage. Each request carries an image, tool definitions and a long cached rubric. In the interactive version, some conversations also rely on async tools. The developer wonders how much of this survives a move to cheaper bulk processing.

Most of it does. The Message Batches API, which runs Messages API requests asynchronously at half price, supports most Messages API features, including vision, tool use and prompt caching. The photos, ordinary tools and cached rubric can go into batch requests.

Async tools are an exception. A batch request can't use the wait tool, and it can't include `status` on a `tool_result` block. Conversations that depend on either one have to be reworked without them or kept out of the batch.